**I'm the Claude admin at my company and our code lives on GitHub. What has to be hooked up so Claude Security can scan it? Is it a one-time thing I do for everybody?**

Part of it is yours and part belongs to each user. As administrator, install the Claude GitHub App and grant it access to the repositories you want scanned. It is the same app that Claude Code in the cloud uses. On a GitHub organization, an owner of that organization may need to approve the installation. You also turn on the GitHub connector in Organization settings > Connectors. After that, each person who uses Claude Security connects their own GitHub account to Claude. Claude Security is a beta feature for Claude Enterprise accounts.